A ski resort's cost export has a validation rule that rejects any Claude spend line without a department. The rule seemed safe, since the department tag on chats and sessions is required. On its first night the export fails.

The rule has to go. In the Usage and Cost Analytics API (beta, header `analytics-usage-cost-2026-08-24`), a report grouped by `tags.claude_apps[<key>]` is expected to contain rows whose value is `null`, even if the tag is required. Among other usage, those rows hold any chat or session that had no value for the tag, and that group includes every incognito chat. The developer should accept `null` as a normal result and route those rows to an "untagged" line instead of treating them as bad data.